Each time a prospect gets in touch, a sales coordinator at a recruiting agency repeats a routine: judge whether they're a good match, enter them in the sales system, look up contact details and tell the team. He wants to know whether anyone has handed that whole chain to an AI.

Elli Rader, Chief Revenue Officer of the engineering firm Blank Metal, did so by building a lead processor plugin in Claude Cowork. As she described it to Anthropic, when a new lead comes in, the plugin scores a fit rating, creates the deal in HubSpot, pulls contact info and posts a summary to Slack.

The plugin doesn't operate in isolation. Rader said it pulls from all of Blank Metal's plugins and custom-built skills at once, which produces a complete picture of how well a potential client aligns with what the firm offers, without anyone piecing it together manually.